A smart mirror prototype is supposed to show, in small print, the phrase its assistant is searching for. The screen shows either empty braces or a JSON parsing error.

Both symptoms come from how the Claude Messages API streams a web search call. The `server_tool_use` block, which represents the call, starts with `"input":{}`. The query follows in `input_json_delta` events, each carrying a `partial_json` string, and a single fragment is not complete JSON. Anthropic's `claude-opus-5-6` example sends `""` first and `{"query` second. Joining all of its fragments in plain Python gives the input:

```python
import json

fragments = ["", '{"query', '":', ' "weather', " NY", "C to", 'day"}']
print(json.loads("".join(fragments)))  # {'query': 'weather NYC today'}
```

The concatenated string is `{"query": "weather NYC today"}`. The mirror should append each fragment in order and parse once, after that block's `content_block_stop` event arrives.